**Full Python example for "one tool or none" on Claude Opus 5.6?**

I learn best from code. With the Anthropic Python SDK and `claude-opus-5-6`, how do I keep Claude from requesting two tools in one response?

**Answer:** Write an ordinary tool use request and add the `tool_choice` argument; nothing else changes.

```python
client = Anthropic()

response = client.messages.create(
    model="claude-opus-5-6",
    max_tokens=1024,
    tools=[
        {
            "name": "get_time",
            "description": "Get the current time in a given timezone",
            "input_schema": {
                "type": "object",
                "properties": {"timezone": {"type": "string"}},
                "required": ["timezone"],
            },
        }
    ],
    tool_choice={"type": "auto", "disable_parallel_tool_use": True},
    messages=[{"role": "user", "content": "What time is it in New York and Los Angeles?"}],
)
print(response.content)
```

Although the question names two cities, the `auto` type combined with `disable_parallel_tool_use` limits the response to at most one tool call. A text-only answer is still possible. Keep the flag inside `tool_choice`, since it isn't a top-level parameter.